A hotel group's CFO wants to flip one forecast between expected, good and bad outcomes without keeping three separate files. The 3-statement-model skill in Anthropic's anthropics/financial-services repository handles this with a scenario toggle. It tells Claude to use a dropdown in the Assumptions tab together with CHOOSE or INDEX/MATCH formulas.

The skill defines three scenarios. The Base Case reflects management guidance or consensus estimates. The Upside Case has above-guidance growth and margin expansion. The Downside Case has below-trend growth and margin compression.

The toggle depends on another of the skill's rules, that projection cells must be Excel formulas and never pre-computed values. The stated reason is that the model must flex when scenarios toggle or assumptions change.